**Single-field assistants can be promptable**

A single-field assistant, such as one for legal research, is still a promptable offering on Claude Platform if end customers (your own customers) can ask in their own words and get Claude's answers as written. Promptable means that instructions and output are both open-ended. Covering only one subject area doesn't move the assistant into the non-promptable class when those two conditions hold.